A site reliability engineer has put off a version bump in a Pulumi project for months. He knows how to change the number in the dependency file, but he is wary of the differences that will show up afterwards.

The `provider-upgrade` skill in the Pulumi plugin for Claude covers both halves of this job. Its description says it upgrades any Pulumi provider to a newer version and reconciles the resulting diff, the set of differences that the upgrade produces. The skill is to be used when users want to upgrade or update a provider, and that includes doing so by editing files such as `package.json`, `requirements.txt` or `pyproject.toml`. His plan to change a version in one of those files therefore falls under the skill. He would tell Claude which provider he wants to upgrade.